**Server-side fallback: supported models and platforms**

Server-side fallback, the Messages API feature that reruns a refused request on another model, is in beta on two platforms: the Claude API and Claude Models on Google Cloud (Anthropic managed). It supports ten models:

- `claude-fable-5-2`, `claude-fable-5-1` and `claude-fable-5`
- `claude-mythos-5-2` and `claude-mythos-5-1`
- `claude-opus-5-6`, `claude-opus-5-5` and `claude-opus-5`
- `claude-sonnet-5-6` and `claude-sonnet-5-5`

Requests send the `server-side-fallback-2026-07-01` beta.